One research paper can use as many tokens as fifty ordinary webpages when Claude retrieves it from a URL. The typical figures are about 125,000 tokens for a 500 kB research paper PDF, against about 2,500 tokens for a 10 kB average webpage. A 100 kB large documentation page falls between them at about 25,000 tokens. These approximate numbers help with sizing requests that use the Claude API's web fetch tool.